**Q: I want to use a Claude judge for my RAG evals like the Cookbook does, but my bot is wordy and loves bullet points. Won't it get failed every time it doesn't match the reference text?**

That didn't happen in the recorded run of the Claude Cookbook guide on retrieval augmented generation (RAG), published July 2, 2024. There the judge, Claude 3.5 Sonnet, graded on substance and not on wording. It repeatedly returned `true` for generated answers that rephrased the reference answer, reformatted it or elaborated on it. One answer passed after presenting the same content as bullet points, and another passed with an added mathematical explanation and code example.

Those passes came with two conditions: the generated answer kept the critical information from the reference answer, and nothing in it contradicted the reference.